**Spans from a script the agent ran**

Imagine a Claude Agent SDK agent using the Bash tool to launch a program that is instrumented with OpenTelemetry. The program's spans join the agent's trace (beta), appearing beneath the `claude_code.tool.execution` span for that command. The link holds only when trace-context propagation is enabled. In that case the Claude Code CLI hands the parent context to each Bash command and each PowerShell command it starts, using the `TRACEPARENT` variable.